**Prompt caching on the Claude API: what it saves and when**

An agent on the Claude API resends its tools, system prompt and conversation history with each call, and the model must process all of that before its first output token. Prompt caching stores this repeated opening part, called the prefix, so later calls can skip reprocessing it. The simplest form, automatic caching, needs one top-level field. In Python:

```python
request = {"max_tokens": MAX_TOKENS, "system": system, "messages": history}
request["cache_control"] = {"type": "ephemeral"}
```

The model and its settings are added to `request` as usual. On a later call, `usage.cache_read_input_tokens` in the response tells you whether the cache was read.

The payoff depends on the workload, as two measurements from the Claude Cookbook's latency optimization notebook (November 2, 2026) showed.

The first was an eval of short agent tasks on Opus 5.5 at medium effort. Caching lowered the cost per task by 85%, from about $0.25 to about $0.04. Accuracy went from 99.0% to 98.4%, which was not a significant change. Speed hardly moved: p90 time to first token (TTFT) went from 0.70s to 0.69s, and p50 time to last token went from 6.1s to 6.2s, both inside run-to-run noise. Those tasks averaged 3.5 calls on prompts of roughly 17,000 tokens, which left a cache read little to skip.

The second used a system prompt of about 146,000 tokens on Haiku 5.5 at low effort, in a two-turn conversation. The second turn's answer began after 1.7s without caching and after 0.5s with it, taking the median of five runs.

The difference comes from scale. TTFT savings rise with the length of the cached prefix and with the number of calls that reuse it, so longer-horizon tasks with many turns accumulate more of them.